Some things a lawyer asks for in the middle of a matter, and other things change while nobody is watching. These two situations get different tools in the Legal Builder Hub, the plugin for finding and installing community legal skills in Anthropic's claude-for-legal repository on GitHub. On-demand needs go to interactive commands, which do nothing until the user invokes them. Background changes go to scheduled agents, which the plugin's README describes as being "for what moves while you're not looking."